**`service_account` on the token exchange activity**

`service_account` is a string field on `ccr_agent_proxy_anthropic_oidc_token_exchanged`, the Compliance API activity recorded when the Claude Code agent proxy exchanges a minted identity token for short-lived cloud credentials. For the "gcp" target, it gives the Google Cloud service account the federated token was exchanged into, e.g. "example@example-project.iam.gserviceaccount.com". It is empty in two cases: when the federated token was used directly, and when the credential's target is something other than "gcp".